**How to add a connector after your OAuth app is already in review**

You published your app for signing in with Claude (beta) without including a connector, and now want Anthropic to review that connector for the **Continue with Claude** sign-up dialog box.

1. **Find the connector.** In the Claude Console, open the app's **Settings** tab and look under **Connectors**. A missing row or test button points to one of these:
   - Your account lacks Console Admin or a role that manages the listing.
   - The listing is unpublished, isn't **Verified**, or has several server addresses.
   - **Authentication requirement** is something other than **Always required**.
   - The connector shows a form in Claude before connecting, such as a region picker, which also suppresses the dialog box.
2. **Test it** on its test page on claude.ai.
3. **Confirm your readiness.** Anthropic can turn on the dialog box the moment it approves the app. Continue only if you can show your sign-in button to everyone then.
4. **Submit.** From your default workspace, use **Submit for review** under **Connectors**. It might not be available. When it is, the connector joins the app's review, replacing the **Include your connectors** choice at publish time.
5. **Show the button to everyone** once the app's status is **Active**.
6. **Read the connector's own status.** Anthropic can approve an app and not approve its connector.
7. **Test from the listing** when the dialog box appears. Use a logged-out browser and a Free, Pro, Max, or Ultra account with neither the connector nor an account in your product. Add the connector, click **Continue with Claude**, complete the connection, and compare the pages with those from step 2.